**Support ticket: "Which people are behind the row with no cost code?"**

*Request.* Our eligible Claude Enterprise organization uses the beta Usage and Cost Analytics API report grouped by `tags.claude_apps[cost_code]`. Next to the rows for our cost codes, there is one row with no value. We want to know whose usage it is.

*Reply.* That row is normal. The response returns a row for every tag value with usage or cost, and a further row for usage that has no value. To break it down by person, make two changes to the request:

1. Replace the tag grouping with `actor`.
2. Add a `claude_apps` filter whose value is empty. In a URL it is written `tags[claude_apps][cost_code][]=`, with your tag key in the place of `cost_code`.

The result shows who has usage with no tag value, for example usage that no department has been assigned.

*Before you contact anyone on the list.* Confirm that members are able to tag chats and sessions outside projects. An owner enables this on the claude.ai tags page (https://claude.ai/admin-settings/tags) by setting **Chats and sessions** for the tag to **Optional** or **Required**. Keep in mind as well that a member can tag all their work and still have cost without a tag value.

*Two related cautions.* If the tag-grouped report shows a value that begins with `anthropic:unknown`, it isn't among your tag's values. Grouping by `tags.claude_apps` also has limits, so check them before you alter the range or add a dimension to that report. The considerations for a report by project tag, the report that counts only project tags, apply to your report too.